The charter of the Model Context Protocol (MCP) Transports Working Group first appeared with the date 2026-08-23, which its changelog recorded as "Initial charter". The charter sets out the group's mission, scope, leadership, decision rights, operations and success criteria for work on MCP transport bindings and transport-adjacent protocol architecture. A later changelog entry was dated 2026-11-06.